# Questions and Answers: Organizing and Reviewing Claude Code Plugin Agents

These answers follow the agent-development skill in the plugin-dev toolkit (`anthropics/claude-plugins-official`). Agents are autonomous subprocesses, each defined in a Markdown file.

**Where do a plugin's agent files go?**
They go in the plugin's `agents/` directory, with names such as `analyzer.md`, `reviewer.md` and `generator.md`. All `.md` files in that directory are auto-discovered.

**What name does an agent get?**
Agents are namespaced automatically. For a single plugin the name is `agent-name`, and with subdirectories it is `plugin:subdir:agent-name`.

**Can every agent share one color and broad tool access?**
The skill advises against both giving all agents the same color and granting unnecessary tool access. Tools should be chosen by least privilege. For the model, it recommends `inherit` unless there is a specific need.

**Where should trigger scenarios be written?**
The description should name 2-4 of them in prose. The detailed worked scenarios belong in a body section titled "When to invoke", as prose bullets. A generic description without trigger scenarios is a listed mistake.

**What should a reviewer look for in the system prompt?**
It should state responsibilities specifically, give a step-by-step process, define the output format, include quality standards, address edge cases and not ignore error cases. It should stay under 10,000 characters.

**How can an author tell that an agent triggers?**
The skill's procedure is to write the agent with specific triggering examples, test with similar phrasing, check that Claude loads the agent and verify that it provides the expected functionality. Skipping testing is among the things the skill warns against.